Which model suits a job, how to put together a minimal eval (evaluation), and whether to rework a prompt or change models first are three questions that each match a lesson title on Claude Academy. Those titles are "When to use what model", "Build a minimum viable eval", and "Iterate the prompt before you upgrade the model". Together they make up the whole "Before launch" part of the course "Introduction to evals".